**What has to happen before customers can relink**

Customers relink last when a Linked billing app (beta, Claude Platform OAuth) recovers from an archived operator. The work starts by unlinking them all in the Claude Console, since the unlink endpoint depends on the archived account. Next comes another service account with its federation rule, which must be a member of the default workspace. On the **Client authentication** tab, **Change** under **Operator service account** lets it be selected, and **Change service account** confirms. The back end then authenticates as that account, and a few minutes should pass before customers link again.